Runway Agent is the creative agent from Runway, a company that builds foundational AI with products for creative teams, developers and robotics. The agent pairs Claude's reasoning with skills written by Runway's in-house Technical Artists and directs 60+ media models from one conversation. According to Runway, work that took its customers' teams days across several tools often comes together in hours with Runway Agent. The speed claim is Runway's own, as reported in Anthropic's customer story on the company.